**Decision Guide: Music and Subtitle Lines in a QuickDesign Seedance Prompt**

The QuickDesign skill, published in anthropics/claude-plugins-community, gives Claude rules for when to suppress background music and burned-in captions in Seedance reference-to-video (R2V) prompts. The QuickDesign README lists R2V under Seedance 2.0. The suppression text is:

```
No music score. No subtitles or on-screen text.
```

**1. Does the prompt use `--generate-audio` and also include quoted speech?**
If both are true, the default applies and the two sentences go in as written. The skill rules out a longer version and rules out an enumeration of ambient sounds.

**2. Has the user explicitly asked for music or for burned captions?**
These are the only grounds the skill gives for skipping the lines. Requests for music look like "with a beat", "cinematic score" or "müzikli". Requests for burned captions look like "with subtitles", "altyazılı" or "TikTok-style text overlay". Without an explicit request of either kind, the lines stay.

**3. Is there text in the reference image?**
Signage, product packaging and a mural with words are the skill's examples. Its authors report that Seedance sometimes extracts such text and redraws it as a caption-style overlay. In that case one explicit pin is added on top of the standard line rather than in place of it:

```
Only the text that exists in @Image1 itself — no additional text overlays.
```

**4. Can the user see what was chosen?**
Claude is told to surface "music: off" and "subtitles: off" in the plan summary for the video. They appear as flags that the user can flip, which gives the user a place to ask for music or captions.